**Decision guide: forked skill, conversation fork, or subagent with skills in Claude Code**

Claude Code has several ways to hand work to a subagent. Three questions sort them out.

**Does the task rely on what has been discussed so far?** If it does, fork the conversation, which passes the whole discussion to the subagent. A skill with `context: fork` in its frontmatter sounds similar and behaves differently. Claude Code launches a fresh subagent of the type named in the `agent` field and uses the skill content as its prompt. None of the conversation history comes along, so the instructions must be complete by themselves.

**Does the skill state a task?** Reserve `context: fork` for skills with explicit instructions. If the body holds only guidance such as "use these API conventions", the subagent has nothing to act on and comes back without meaningful output.

**Where should the task come from?** Skills and subagents combine in two directions:

| | Skill with `context: fork` | Subagent with a `skills` field |
| :- | :- | :- |
| System prompt | Supplied by the agent type | The subagent's markdown body |
| Task | The `SKILL.md` content | Claude's delegation message |
| Also loaded | CLAUDE.md, per the agent's startup context | Preloaded skills and CLAUDE.md, per the subagent's startup context |

Choose the forked skill when you want to write the task once and pick an agent type to execute it in isolation. Choose the `skills` field when you are defining a custom subagent that uses skills as reference material and receives its task from Claude.